Citation verification in the takedown skill of Anthropic's claude-for-legal ip-legal plugin covers every case or statutory citation, such as those in internal memoranda around a DMCA notice. Each must be verified on a legal research tool and carry one of five source tags:

- `[Westlaw]`
- `[CourtListener]`
- `[user provided]`
- `[model knowledge — verify]`
- `[web search — verify]`

Citations with a `verify` tag are checked first. When a configured research tool comes up thin, the skill directs Claude to present options to the user and forbids silently filling the gap from the web or from model knowledge.